# Scheduled tasks and automatic deletion in Claude Desktop on 3P: reference notes

Claude Desktop on third-party (3P) deletes idle chats after `chatSessionRetentionDays` days and idle tasks after `taskSessionRetentionDays` days, if an administrator sets those keys. Scheduled tasks affect that deletion in three places.

**The project's chats and tasks.** Since 20.10192.0, these stay until the project has been unused for the period. A scheduled task that is on in the project holds them as well, unless `scheduledTasksEnabled` is set to `false`. Reminders also hold them: after the user sets one on a thread of the project, the period has to pass from the reminder's time before they go. Claude Desktop 20.12914.0 or later treats a reminder that Claude set in one of the project's tasks the same way.

**The runs themselves.** An active project doesn't protect the runs of its scheduled tasks. Each run is removed once that run has been idle for the period. Where project chats are on, runs instead stay alongside the project's other tasks.

**Artifacts left by deleted chats.** On 20.10192.0 or later, a live artifact (an interactive page), a design, or a deck survives the automatic deletion of the chat that made it if the user or Claude opened or changed it within the `chatSessionRetentionDays` period. It goes once it has been untouched for that long. Earlier versions remove it with the chat, in use or not. Scheduled tasks can stretch this by up to 30 days:

- while a run is due or under way
- on 20.12914.0 or later, after a run fails, or starts without one of the task's folders or without the bootstrap server's settings, until a run of that task ends well

The second case lasts for no more than the same 30 days.